**Q: We already have a homemade tool called `browser`. Can it sit next to Anthropic's browser toolset while we compare the two?**

Only if you rename yours. The Claude API returns an `invalid_request_error` when a tool named `browser` appears alongside `browser_toolset_20260801`, and likewise when a tool named `computer` appears alongside `computer_toolset_20260801`. Declaring two entries of the same toolset in `tools` produces the same error.

One entry of each toolset is allowed in a single Messages API request:

```json
[
  { "type": "computer_toolset_20260801" },
  { "type": "browser_toolset_20260801" }
]
```

These two client toolsets share member names such as `screenshot`, and a custom tool might share a member's name too, so dispatch calls on the `toolset_name` and `name` pair.